**Email Marketing Skills - Automations.app: What the Plugin Covers**

Email Marketing Skills - Automations.app is a plugin listed in the Claude marketplace. Its publisher is Poptin, and it bundles 21 skills. The listing names four things that the skills help plan: email marketing campaigns, email automations, segments and signup flows.

Much of the work concerns the messages themselves and the order in which they go out. The skills draft newsletters and promotions. They also map flows, meaning sequences of emails tied to a situation in a subscriber's relationship with a business. Three flows are named: welcome flows for people who have just joined, abandoned cart flows for shoppers who left a purchase unfinished, and win-back flows for subscribers who have drifted away.

Segments answer a different question, which is who receives a given message. A segment is a subset of a mailing list, and the plugin's skills group subscribers by behavior.

A further area is deliverability, the matter of whether sent email reaches its recipients. The plugin audits deliverability, and the listing says that the audit includes SPF, DKIM and DMARC, three standards used to authenticate the sender of an email.

Taken in order, these parts of Poptin's plugin address what an email says (newsletters and promotions), when in a sequence it is sent (welcome, abandoned cart and win-back flows), which subscribers it is meant for (behavior-based groups) and whether it arrives (the deliverability audit).